**Briefing for developers: building Claude into a legal product**

*Integration route.* Anthropic's Claude for legal teams page says Claude can be embedded into a legal platform or product through the API and the Agent SDK. It names three kinds of systems that Claude can be brought into this way: contract lifecycle management, matter management, and e-discovery.

*Data access.* Legal data reaches Claude through plugins that use the open Model Context Protocol, abbreviated MCP. According to Anthropic, these plugins bring in contract systems, document repositories, and matter data. The two routes point in opposite directions: the API and Agent SDK put Claude inside a legal system, and MCP plugins bring a team's legal data into Claude.

*Model testing.* Under the heading "Models built for legal reasoning," Anthropic states that Claude is tested on contract review, citation accuracy, and long-document comprehension, and that its models meet high legal benchmarks. This is Anthropic's own claim about its models. A testimonial about Harvey on the same page adds one figure, reporting that Claude Opus 4.7 scored 90.9% on Harvey's BigLaw Bench, "the highest of any Claude model."

*Controls for sensitive data.* Anthropic says Claude can be run in sandboxed containers. It lists three further safeguards as built into the SDK:

- network controls
- credential isolation
- audit logging

These appear on the page under the heading "Configured for sensitive data."